`GET /v1/organizations/spend_limit_increase_requests` is the Claude API endpoint called List Spend Limit Increase Requests. It lists spend limit increase requests, and the order is most recent first, so newer requests appear ahead of older ones. The path contains no request ID, unlike the get, approve and deny endpoints of the same resource.

```
GET /v1/organizations/spend_limit_increase_requests
```